**The "See, create, edit, and delete your Anthropic-managed Claude Platform resources" checkbox**

**See, create, edit, and delete your Anthropic-managed Claude Platform resources** is the label of a checkbox that Google can show during Claude Desktop's in-app Google sign-in (19.28495.1 or later) to Claude Models on Google Cloud (Anthropic managed). Users must select it to finish signing in. Administrators who deploy this method should tell their users about the checkbox.